# How to pack an html-plan page with pack.mjs

A plan written with the html-plan plugin (anthropics/claude-plugins-community) is turned into a single file by the script `pack.mjs`, which needs `node`. The command has this form:

```
node runtime/pack.mjs plan.html [--root <repo>]… [-o out.html] [--lint-only] [--artifact] [--quiet]
```

1. **Point it at the code.** Blocks that cite existing code with `src=`, and the excerpts behind rows of a call tree, are filled from the folder given by `--root`, or from git where `ref=` is set. When `--root` appears more than once, the script searches those folders in order and then looks beside the page.
2. **Run it and read the lint results.** Each block is checked with the parsers that the browser itself uses, and the shape of the claim tree is checked as well. An error prevents the file from being written. A warning is a budget for word count or phone width, which you should either fix or accept knowingly.
3. **Collect the output.** The script inlines the runtime and any local images and writes `plan.packed.html`.
4. **Add `--artifact` if a host wraps the page.** That flag produces a second file, `plan.artifact.html`, which has no `<html>` or `<body>` of its own and is meant for a host that supplies them.
5. **Review the file list.** The script never reads beyond the `--root` folders and the page's own folder, and it refuses any file that looks as if it holds a secret. Its run finishes with a list of every file whose code ended up inside the page. The skill's blocks reference says to check that list before you publish or share.